A junior developer at a game studio is building a dashboard of agent settings. She expected a plain true-or-false field for each capability and cannot find one, so she is unsure how on and off are laid out.

In the `anthropic_beta_agents` data source of the Anthropic Terraform provider, these settings are nested attributes. Under `items.multiagent.multiagent_20261001` sit `advisor` (consulting an advisor model), `subagents` (spawning session threads) and `workflows` (starting workflow runs). Each of the three has two read-only nested attributes, `disabled` and `enabled`:

```text
advisor.disabled      advisor.enabled
subagents.disabled    subagents.enabled
workflows.disabled    workflows.enabled
```

The three `disabled` schemas list no attributes of their own, so she has no fields to read inside them. The details are under `enabled`: `model` for `advisor`, and `inline_agents` plus `predefined_agents` for both `subagents` and `workflows`.